A marketing consultant keeps all his work in Notion, and his partner prefers Canva. Both want prospecting results where they already work.

The grow-pipeline skill in Anthropic's small-business plugin honors a stored output preference of docx, md, notion or canva and delivers the same content in that form. For docx or md, the result is a DOCX or markdown file. For notion, Claude creates a Notion page via the connector, at a named destination and never overwriting. For canva, Claude creates a Canva Doc via the Canva connector: a new design each run, named with the date, with tables turned into lists.

Notion and Canva must be connected for this to work. If the preferred one is not connected, the skill falls back to its visual artifact, an HTML page in the house style, and tells the owner that the missing connection is why.